**Q: Any risk in pushing a plugin build at midday through the Claude Enterprise Plugins API? Content scanning is on, and the plugin is organization-owned and not pinned.**

Yes, members may notice. In that setup (`served_version_pinned` is `false`, scanning enabled), a version uploaded with `POST /v1/organizations/plugins/{plugin_id}/versions` is normally served at once. It typically doesn't sit in storage while the previous version keeps serving.

The catch is that a version served at once can leave members without the plugin while its content scan runs, and also after a scan that fails. If people rely on the plugin during the day, plan for that gap. A pinned plugin behaves differently: an API upload is stored and isn't served until someone chooses it. Pinning is permanent, though, since a plugin cannot be unpinned.